On web, desktop, and mobile, Claude Enterprise organizations can use chat and Cowork as one experience. The feature that provides this is Unified Claude. When Anthropic declared it generally available in the Claude changelog, the company stated that the release covered those three platforms for organizations with the Enterprise account type.